# Questions and answers: large inputs and everyday helpers in the Claude Agent SDK for TypeScript

**Can an agent read only part of a long PDF?**
Yes. Version 0.2.30 added an optional `pages` field to `FileReadToolInput` for reading specific page ranges. The page-extracted results come back in the `parts` output type, which the same release added to `FileReadToolOutput`.

**How is a very long conversation loaded without reading it all into a view?**
`getSessionMessages()` paginates through `limit` and `offset` options. It was added in 0.2.59 and reads from the session's transcript file. For large sessions with compacted history, 0.2.69 improved its memory usage.

**Does a shell command with huge output keep consuming memory?**
Release 0.2.45 addressed that: RSS, the resident memory of the process, no longer grew unboundedly with command output size.

**Which release added Claude Sonnet 4.6?**
Support for Claude Sonnet 4.6 was also part of 0.2.45.

**Is debug logging controllable from code?**
It became so in 0.2.30, through the `debug` and `debugFile` options.

**How does an app learn which subagents are available?**
It calls `supportedAgents()`, a method that 0.2.63 added to the Query interface.

**What happens when no subagent type is given?**
Version 0.2.70 changed `AgentToolInput.subagent_type` to optional, and leaving it out selects the `general-purpose` agent.

**Can the SDK propose a next prompt?**
Version 0.2.47 added `promptSuggestion()` on `Query`, which requests suggestions drawn from the current conversation context.